**Policy prepends `https://` to bare hosts. Does that rewritten URL flow on to my driver?**

It doesn't. In the beta SDK browser toolset (Python and TypeScript), the URL policy only allows or refuses, and your driver's `navigate` receives the URL as Claude wrote it. Claude can omit the scheme, so `example.com` may show up exactly like that. Repeat the policy's scheme test inside `navigate` so that the browser opens the address that was actually checked. Anthropic's example uses this test in Python:

```python
import re

SCHEME_PREFIX = re.compile(r"[a-z][a-z0-9+.-]*:", re.IGNORECASE)
with_scheme = url if SCHEME_PREFIX.match(url) else f"https://{url}"
```

The TypeScript pattern is `/^[a-z][a-z0-9+.-]*:/i`. Leave `"back"`, `"forward"` and `"reload"` alone, because those `navigate` values aren't URLs.